**Q: I run a small shop myself, so I'm curious. How bad was financial admin for Qonto's customers before the company launched its AI agents?**

It cost them up to 8 hours each month, according to Forrester's analysis for Qonto's customers. Anthropic's case study on Qonto describes where the time went before the agents arrived. An owner running payroll ended each month with 15 or 20 pay slips and made one manual transfer for each. Client lists lived in a CRM or spreadsheet, and every invoice was re-keyed into Qonto one at a time. There was also a loss of insight: with no finance expertise in-house, cash flow lived in hand-built spreadsheets while account data went unused for decisions.